**Bigger scan, worse reading?**

*I believed more megapixels always help. I send huge, heavily compressed JPEGs of transit maps to Claude Haiku 4.5, and it struggles with the station names.*

Extra pixels may not survive. An image beyond the model's limits is downscaled, and for Claude Haiku 4.5 (standard tier) the limits are a 1,568 px long edge and 1,568 visual tokens, each token being a 28×28-pixel patch. That resizing might make text less legible, and heavy JPEG compression can make it difficult to read too.

Important text should be legible and not too small. Consider resizing the map yourself, cropping it, or doing both. Be careful with the crop, though: don't cut away key visual context, such as the map's legend, solely to enlarge the names.